**The `Message` object wrapped by `message_start`**

`message_start` opens a Claude Messages API stream by sending a `Message` object that is only partly filled in. Its `id`, `role`, `model` and `usage` fields already hold values. Its `content` is an empty array, and both `stop_reason` and `stop_sequence` are `null`. An example from a Claude Opus 5.6 stream:

```sse
event: message_start
data: {"type": "message_start", "message": {"id": "msg_1nZdL29xx5MUA1yADyHTEsnR8uuvGzszyY", "type": "message", "role": "assistant", "content": [], "model": "claude-opus-5-6", "stop_reason": null, "stop_sequence": null, "usage": {"input_tokens": 25, "output_tokens": 1}}}
```